The practice manager of a veterinary clinic chain added the lab-results login by hand in claude.ai so that Claude could fetch results from Slack. She assumes scripts can't touch it, yet a weekly reporting script runs with the same admin key as the rotation pipeline.

That login is a credential in a Claude Tag Bundle, which holds secrets for outside services that Claude works with from Slack. In the Claude Tag API (beta, Claude Enterprise organizations only), any Enterprise Admin API key with the `write:claude_tag` scope can update or delete a Bundle's credentials, including ones that people added outside the API. The exception is a read-only credential, whose `read_only` field is `true`.

Limit who holds a key with `write:claude_tag`. The reporting script only lists credentials, so a key with `read:claude_tag` is enough for it, and the write scope stays with the pipeline that makes changes.